A C# developer who wants diagnostics from a Model Context Protocol (MCP) server running over standard I/O (STDIO) can't print them with `Console.WriteLine()` or `Console.Write()`, since those calls go to stdout and break the server by corrupting its JSON-RPC messages. The messages need another destination. Best practice for C# MCP servers is to adopt a logging library whose output goes to stderr or into files.